**Is there an API equivalent of the Test setup button? I'd rather script the check than click through the Claude Console.**

Yes: the Admin API's activate call on an External Storage, which is Anthropic's record of your bucket for customer-owned storage in Enterprise Frontier Safeguards (beta). **Test setup** in the Claude Console sends that very request, so a script and the button ask Anthropic for the same check of your Google Cloud Storage setup. In the Python SDK:

```python
import anthropic

client = anthropic.Anthropic()

storage = client.beta.organization.external_storage.activate(
    "estrg_01SDCCSbTxrXDpWc1phhtcfK"
)

print(f"status: {storage.status.type}")
```

A pass shows up as the status `available` in the API, while Console users wait for **Ready**. Scripting doesn't remove the Console from the process completely, because the Terraform setup file still comes from there.